**Question:** Claude apps gateway, need to keep idle Claude Desktop sessions for a few people only. I set `taskSessionRetentionDays` at the bottom of the policy list. Good?

**Answer:** That needs changes. The gateway uses `coworkSessionRetentionDays`, the earlier name of `taskSessionRetentionDays`. And order matters. Use a policy that matches only those users, put it ahead of every other policy that matches them, and in its `desktop` block set `chatSessionRetentionDays`, `coworkSessionRetentionDays`, and `codeSessionRetentionDays` to `3650`. All three belong there. If the policy leaves one out, those users can pick up a shorter period for that key from a policy listed later, such as the catch-all policy, and their idle sessions of that kind can be deleted under it.